An organization that wants its own key to encrypt some of the data it stores on the Claude Platform can now do so, provided it is eligible. Anthropic reported this in the Claude changelog under the title "Customer-managed encryption keys are now available on the Claude Platform." The entry gave the status as generally available and used the short name CMEK for customer-managed encryption keys.